**Q: My understanding is that for an ELA lesson, Anthropic's `k12-lesson-differentiation` skill uses my state's own wording of the standard when the Learning Commons Knowledge Graph has it. Correct?**

Yes. The skill tells Claude to resolve the standard with the Knowledge Graph tool `find_standard_statement`, passing `academicSubject="English Language Arts"`. When the teacher's U.S. state is known, Claude also passes `jurisdiction="<state>"`. If the graph then returns a state-specific standard, Claude is to use that standard's code and text verbatim. A search by code with a known state has this shape:

```
find_standard_statement(code=<code>, academicSubject="English Language Arts", jurisdiction="<state>")
```

Three things are extracted from the chosen standard: its verbatim text, its `code`, and its `caseIdentifierUUID`, the identifier that later Knowledge Graph calls require.